**Q: I figured we could work out our interim review triggers once data start coming in. Does the FDA clinical protocol template in the anthropics/healthcare clinical-trial-protocol skill go along with that?**

A: It points the other way. Section 9.4.6 says to "Pre-specify, to the extent possible, the criteria that would prompt an interim review of safety and efficacy data and trial futility." Those criteria should therefore be written into the protocol in advance as far as you can manage. A related condition concerns sample size: if the interim analyses could result in an adjusted sample size, the protocol should discuss the statistical algorithm to be used when evaluating results.